Putting a User into an RBAC Group through the Claude API is possible unless an identity provider provisioned the group. Groups of that kind have the source type `"scim"`, and the API cannot change who belongs to them. For other groups, the request is a `POST` to the `members` path under the group's ID:

```
POST /v1/organizations/rbac_groups/{rbac_group_id}/members
```

This beta organization endpoint is called Add RBAC Group Member.